A developer at a small advisory firm reported a weakness in the Claude for Financial Advisors plugin through HackerOne. His manager now wants to know whether a patch is certain to arrive and whether anyone is watching the project.

The security policy of the anthropics/claude-for-financial-advisors repository makes no promise of a patch. It describes the repository as a reference implementation that is not actively monitored. Reports made through HackerOne do reach Anthropic's security team, so the developer used the channel that the policy names. Fixes to this repository, however, are "best effort and not guaranteed." The README agrees, calling the project not actively maintained or monitored and provided AS IS, without warranty. The developer can tell his manager that the report goes to Anthropic's security team and that the firm cannot count on a fix being released.